A bakery chain runs an agent that plans tomorrow's production. The agent needs stock counts from the chain's own inventory database, so the developer's code runs the lookup. She has the number in hand but doesn't know how to hand it back to the agent.

In Claude Managed Agents (a beta API, under `client.beta` in the TypeScript SDK), a tool that the client's own code executes is a custom tool. Its output goes back as a `user.custom_tool_result` event. That event has a `custom_tool_use_id`, naming the call it answers, and a `content` array of blocks holding the output:

```typescript
await client.beta.sessions.events.send(session.id, {
  events: [
    {
      type: "user.custom_tool_result",
      custom_tool_use_id: "sevt_abc123",
      content: [{ type: "text", text: "Flour in stock: 180 kg." }],
    },
  ],
});
```

Even a one-line answer is wrapped as a text block inside the `content` array.